# Code review: tightening safeguards for a Claude Code automation

The pull request under review touches an Agent SDK hook, an auto mode rule list and a Claude apps gateway upstream.

**Comment 1: hook callback. Approved.**

```diff
+ onFailure: "block"
```

Claude Code 2.1.317 (November 3, 2026) added this option for Agent SDK hook callbacks. This callback decides whether an action may proceed. With the option, a failing callback blocks the action; without it, the action would be allowed to run.

**Comment 2: `autoMode.allow`. Fix the description.** The new list leaves out `"$defaults"`, and the pull request text claims this drops auto mode's built-in rule on scheduled-task prompts. That describes older versions. Claude Code 2.1.316 (October 31, 2026) changed auto mode so that omitting `"$defaults"` no longer removes that rule.

**Comment 3: Bedrock upstream. Change requested.** The author enabled an Amazon Bedrock guardrail's prompt attacks filter, which needs prompts wrapped in input tags. Version 2.1.316 added `guardrail.input_tagging` on gateway Bedrock upstreams to do the wrapping. The description says the system prompt should be tagged too, so the value to use is `all_messages_and_system`.

**Comment 4: the prompt reported during testing. No action.** The author saw Claude Code ask for confirmation before a shell command that included their login address. Version 2.1.317 added a check that asks before a web or shell tool call sends the user's account email address to the network.